**Adding Claude's reviews without changing the review workflow**

A team can keep its current GitHub review process as it is while Claude's agents comment on pull requests. Even a finding marked 🔴 Normal, a bug that should be fixed before merging, arrives as an inline comment; Claude neither blocks the pull request nor grants it an approval. That behavior is part of Code Review for Claude Code, which runs for Team and Enterprise organizations that haven't enabled zero data retention.